An agent that you resumed can end up paused a second time on a self-hosted Claude Managed Agents server. The repeat pause comes from the next risk detection check, which is able to pause any resumed agent that continues to qualify. The explanation is that the agent still meets the rule for pausing agents automatically, known as **Pause agents automatically**.